**Finding out which event types an MCP server accepted**

A client may request several event types in `subscriptions/listen` and get only some of them, because a server on Model Context Protocol (MCP) version 2026-07-28 leaves unsupported notification types out of its acknowledgment. The types that remain are the ones the server has agreed to honor. When the params read `{"_meta": {"io.modelcontextprotocol/subscriptionId": 4}, "notifications": {"toolsListChanged": true}}`, the server has accepted tool list changes. The place to look is the `notifications` field of the `notifications/subscriptions/acknowledged` message.